**Q: Can Claude get around the `Remove-Item` protection by shelling out to `cmd` from PowerShell?**

Not by default for system paths, as long as you run Claude Code v2.1.283 or later. With the PowerShell tool enabled, the protection for system paths also covers `rd`, `rmdir`, `del`, and `erase` when Claude runs them through `cmd`. System paths are the filesystem root, drive roots, the top-level directories of each, and your home directory. A command like this one is denied in every permission mode, and you aren't prompted:

```powershell
cmd /c rd /s /q C:\Users
```

The check is on unless someone disables it by setting `CLAUDE_CODE_DISABLE_POWERSHELL_CMD_RM_DENY=1` in the environment that launches Claude Code.